**Throwaway Perforce workspaces pile up after every session**

A game studio's build engineer keeps source in Perforce. She wrote a script that gives each isolated Claude Code session its own working copy, and now she deletes the leftovers by hand every Friday.

Her script is a `WorktreeCreate` hook, which replaces Claude Code's default `git worktree` behavior and returns the path of the new directory. The missing half is a `WorktreeRemove` hook, the event that runs when Claude Code cleans up a worktree that a `WorktreeCreate` hook created. Whoever configures the first should pair it with the second to control cleanup.

Her colleagues on a plain git repository need neither hook: for git-based worktrees, Claude Code cleans up automatically with `git worktree remove`. Before her hook deletes a directory, it should check for uncommitted work and for a disk mounted inside.